Credentials leave the standalone proxy of Anthropic's Sandbox Runtime (srt) as bearer tokens unless their class is marked otherwise, apart from the `github` class when it goes to `github.com`. To have a class sent as HTTP Basic, its value has to be the base64 of `user:password`, and the host names the class when it starts `srt-proxy`. The flag that takes those class names is:

```sh
--basic-credential-class <names...>
```